**Do prompt caching breakpoints stay where I first put them in a computer use loop?**

*I set four `cache_control` markers on the opening request and never touched them again. Fine?*

Only one of the four stays put. A Claude API request allows four `cache_control` breakpoints, and a computer use loop divides them like this:

- One goes after the system prompt and tool definitions.
- Up to three go on the most recent turns, one per turn, on that turn's last `tool_result` block. Advance these every turn.

Watch out for batch actions, where Claude makes several computer tool calls in one turn. Several breakpoints within one batch act as a single breakpoint, yet each of them still counts toward the limit of four, so the extras are wasted.